`skills/oauth/references/granular-scopes.md` is a reference file in the partner-built Zoom plugin of the anthropics/knowledge-work-plugins repository. Its tables pair each Zoom Phone API endpoint with the granular OAuth scopes that endpoint needs. A Zoom Phone scope follows the pattern `phone:<action>:<resource>` and usually ends in `:admin` or `:master`. Four actions appear: `read`, `write`, `update` and `delete`. In the Group Call Pickup, Groups, IVR, Inbound Blocked List and Line Keys groups, every endpoint is listed with both suffixes, as updating group policy shows:

```
phone:update:group_policy:admin
phone:update:group_policy:master
```